MCP tunnels in claude.ai, which connect private Model Context Protocol (MCP) servers as custom connectors, require the Claude Enterprise plan. Even on that plan, some compliance configurations rule them out. Anthropic turns the feature on for each organization separately, and nobody inside the organization can switch it on from claude.ai, whatever role that person holds.